**Briefing: Where the Early Reachability Audit Looks and What It Looks For**

*Subject:* stage 2 of the attack-surface-analysis skill in Anthropic's Claude Security plugin, which maps code reachable before authentication, without victim action, or ahead of a required protocol transition.

*Starting points.* The audit inventories four kinds of entry point: network listeners and their message handlers; IPC endpoints; inputs that are processed automatically on arrival; and, in client or agent software, paths that run on receipt without the victim doing anything. Entry points present only under some configuration belong on the list too, for example a listener started by an option.

*Patterns checked along the way.* Six shapes get attention:

- dispatch tables that register handlers in every state and rely on each handler to check state
- certificate chains, tickets or signatures parsed cryptographically before any identity exists
- resumption and fast-path machinery that reaches application-adjacent code before authentication fully completes
- unauthenticated control or diagnostic messages carried inside an otherwise authenticated channel
- pre-authentication error paths that format, reflect or log attacker input
- session objects allocated and mutated on behalf of unauthenticated peers

*What marks a path as sensitive.* The term applies where a defect would carry high consequence. Qualifying paths parse or decode attacker-controlled protocol messages, certificates, compressed payloads or file formats; perform cryptography on attacker-supplied material; allocate or index memory from attacker-controlled lengths and counts; handle credentials or make the authentication decision; mutate session or connection state that outlasts a single message; perform privilege operations, process creation or filesystem access under the input's influence; or run in the most privileged process instead of a sandboxed or privilege-separated child. Every property claimed is recorded with the code that shows it.